# Decision guide: four Claude Code 2.1.281 features that come with conditions

Each of these features in Claude Code 2.1.281 has a condition that decides whether or how to use it.

**Do you want to hide commit and PR attribution?** The release added a boolean form for `settings.json` that hides all of it:

```json
{
  "attribution": false
}
```

- If only current CLI versions read the file, this form works.
- If the file is shared across versions, keep the object form of `attribution`. Older CLI versions skip a settings file that holds the boolean.

**Do you want an Amazon Bedrock guardrail on gateway traffic?** The Claude apps gateway accepts `guardrail: {id, version}` on Bedrock upstreams and applies that guardrail to every request sent through them.

- If yes, set it on all Bedrock upstreams.
- If some upstreams should go without it, the remaining choice is none, since the option is all or nothing.

**Does your MCP (Model Context Protocol) server need the user's browser?** URL-mode elicitation lets a server ask Claude Code to open a browser-based flow.

- It was added for 2026-07-28 protocol connections.
- If your server cannot confirm completion, expect no waiting dialog to remain on screen.

**How will you pass agents on the command line?** The `--agents` flag accepts two inputs.

- With `-p`, you can give the path to a JSON file.
- Inline JSON is accepted as well.
- An empty `prompt` is now allowed.